**Q: We're launching Cowork group by group. How should we organize the training for each group?**

Design what Claude Academy calls an enablement program. For Claude Cowork, an enablement program puts three kinds of support in sequence for each cohort, meaning each group of users you bring on: training, office hours, and self-serve resources. You decide the order in which a cohort meets those three. The resource is named "Design enablement program" and is found on the Academy's "Set up and govern Cowork" page. It is separate from the champion program, which concerns recruiting department champions to drive adoption within teams.